Sometimes nobody at a company is the clear owner of one of the five Claude Enterprise rollout decisions. The suggested move is to find the person who runs the function closest to that decision, show them the characteristics the owner needs, and ask who should grow into the role. Those characteristics come from Claude Academy's table matching decisions to owners, which is offered as guidance on whom to involve rather than as a fixed requirement.